Streaming or progressive updates can force an async Python client to collect results on the object itself. For that case alone, Claude's code review in the May 22, 2025 Claude Cookbook "Memory & context management with Claude Sonnet 4.6" suggests iterating over `asyncio.as_completed(tasks)` and guarding each change to `self.responses` and `self.error_count`:

```python
for coro in asyncio.as_completed(tasks):
    result = await coro
    async with self._lock:
        if "error" in result:
            self.error_count += 1
        else:
            self.responses.append(result)
```

The guard is an `asyncio.Lock`, created in `__init__` with `self._lock = asyncio.Lock()`. Code that does not absolutely need shared state should return its results instead.